**Q: Writing the error-handling design for a pipeline on `claude-fable-5-2`. Is there a documented pattern for a request that a classifier declines?**

Yes, Claude Platform covers it under the name refusals and fallback. The pattern has two parts. First, your application handles the classifier refusal as its own case. Second, it falls back, meaning that it retries the request on another Claude model. For your design, that means a branch for classifier refusals from Claude Fable 5.2 and a decision, made ahead of time, about which other Claude model receives the retry. Anthropic's "Refusals and fallback" guide describes how to handle the refusal and perform the retry.